During early prototyping, the maker of a smart greenhouse app labeled each external tool server with its address, so the sensor server became `localhost:8080`. A second one, added later, was labeled `example-mcp`. Both worked on Claude Sonnet 5. On Claude Opus 5.6 the request comes back with a 400 error.

The app reaches these servers through the MCP connector, the Claude API feature that declares MCP servers by name in a request. Claude Opus 5.6 rejects some of those names, and `localhost:8080`, which has a colon in it, is one of them. The label `example-mcp` can stay as it is, because short names built from ASCII letters, digits, hyphens, and underscores need no change.

The fix is a new label for the sensor server, such as `greenhouse_sensors`. Code coming from Claude Opus 4.1 through 5.5, or from Claude Sonnet 5 or 5.5, needs the same review.